**I left every parameter floating in my plan to stay flexible. That's the safe choice in the scientific-problem-selection framework, isn't it?**

No, it triggers a red flag. The Meta-Framework in the Bio-Research plugin's scientific-problem-selection skill treats zero fixed parameters as under-constrained and sends you from Skill 4 (Parameter Strategy) back to Skill 1 (ideation). The opposite extreme is flagged too: more than 2 fixed parameters marks the project as over-constrained, with the same return to Skill 1. A researcher who has fixed three parameters and one who has fixed none both go back to ideation, while the Skill 4 checkpoint looks for 1-2 meaningful fixed parameters.